**Dividing the work between Claude and application code for boxes**

A chart parser may store positions as proportions of the image rather than as pixels. Having Claude do that conversion gives poor results: prompts for normalized coordinates, for instance on a range from 0 to 1000, are a weak spot. The arithmetic belongs in the program that calls the Claude API. The prompt should spell out the layout wanted, such as `[x1, y1, x2, y2]` for the top-left and bottom-right corners, and ask for the unit Claude handles best, which is absolute pixel coordinates.